Automatic pause, a risk detection setting in Claude Managed Agents, can stop an agent again after an administrator has resumed it. When the setting is on, the next check is able to pause the resumed agent once more. A pause stops the agent's running sessions, blocks new sessions, and ends the sandboxes of all its sessions.